**"Upgrading from research preview": who should read it first**

"Upgrading from research preview" is the guidance for anyone who already has a research preview MCP tunnel in claude.ai, and it should be read first, before working with the Claude Enterprise tunnel stack releases. To tell whether it applies to you, open the tunnel's page in claude.ai. A research preview tunnel's page shows a **Beta** badge or **Beta token**, or it has no **Connect tokens** section.